**Which parts of a kept turn change?**

Text blocks and tool blocks in recent turns carry over exactly as they were when an application keeps those turns after a threshold compaction on the Claude API (beta). Only an assistant turn's `thinking` and `redacted_thinking` blocks are taken out. Should that removal leave the turn with no content at all, the turn itself disappears from the message list, so fewer than three messages may be kept. In the Python example, a truthiness test on each message's `content` does the dropping.

```python
kept = [message for message in kept if message["content"]]
```